**Trust workspace** is a button that a user of the **Code** tab clicks before importing an export file into Claude Desktop on third-party (3P) on a new device. The user first copies the folders of Code sessions and Code scheduled tasks to the same paths on the new device, or to the same place under the new home folder if its path changed. Each folder is then opened in the **Code** tab and trusted. If the import's last screen shows **Folders with Code sessions not imported yet**, the same preparation is done for those folders and the same file is imported again.